**Can a Claude Tag routine post its results in a different Slack channel?**

*"We'd like the weekly digest set up in #team-data to show up in #announcements instead. Possible?"*

Yes, under some conditions. A routine is Claude's standing work for a channel, and it's visible there: results normally post in the channel the job belongs to. You can name another channel as the destination when all of these hold:

- The target is a public channel in the same workspace.
- The job's own channel is also public.
- Claude has been added to the target channel.

If #team-data is private, the digest can't be sent to #announcements. When cross-posting does happen, Claude labels the message with the channel it came from, so readers can see its origin.